Some backup answers in a coding assistant arrive quickly and others slowly, although every request sets `speed: "fast"`. The team would rather have backup answers behave the same way every time.

The assistant uses server-side fallback on the Claude API, in which the API retries a refused request on another model, and its fallback entries (the named backup models) have no `speed`. An entry with `speed` not set runs fast where fast mode is available on that model and has room, and at standard speed otherwise. That explains the mix.

For a fixed result, the team sets `speed` to `"standard"` on the entry. In Python form:

```python
{"model": model, "speed": "standard"}
```

That attempt always runs at standard speed, even though the request asks for fast. Leaving `speed` unset remains the right choice for a team that wants fast speed whenever it can be had.